Routing times are never converted in the claude-for-manufacturing consolidated dataset: `setup_hours` and `run_time_per_unit` keep the values given in the input. Nor is a unit guessed from how large a number looks. It must come from a header or a unit column and is stored in `run_time_unit` as `min`, `h` or `undeclared`. When no unit is declared, or when `routings` and `operation_actuals` disagree on the unit for one part and operation, the problem is reported without any conversion, with both units named, in `time_unit_flag`.